An executive assistant named Grace schedules meetings and passes messages for an operations director. Her company does both with Microsoft products, and she asks whether Anthropic's Operations plugin, from the knowledge-work-plugins repository, arrives set up for them.

For these two categories, the included servers are from other companies. The calendar category, written `~~calendar` in the plugin's files, includes Google Calendar and lists Microsoft 365 as another option. The chat category, written `~~chat`, includes Slack and lists Microsoft Teams as another option. Each of those tokens is a placeholder for whatever tool the user connects in that category. Grace's tools are the listed alternatives in both cases: Microsoft 365 for the calendar and Microsoft Teams for chat. She can use them because the plugin describes workflows by category, and any MCP server in the category works.